`claude-lock.json` is the file to consult for resource IDs after running `ant apply`, the `ant` CLI command that manages Claude Managed Agents resources as files in a repository. It contains a `resources` section. Every entry there is named after the file of the resource, for example `./agents/summarizer.md`, and carries an `id`. The agent ID and the environment ID found this way are the values that `ant beta:sessions create` takes in its `--agent` and `--environment-id` flags.